**LSEG plugin for Claude: three workflow groups, fixed income the biggest, correct?**

Correct. The LSEG plugin for Claude sorts its eight workflows into three areas, and Fixed Income & Rates holds four of them: Bond Relative Value, Swap Curve Strategy, Bond Futures Basis and Portfolio Review. The FX & Macro area has two, FX Carry Trade and Macro & Rates Dashboard. Equities & Derivatives also has two, Equity Research and Option Volatility. The plugin is designed for users with active LSEG data entitlements.